Section 6.1.2, Dosing and Administration, of the FDA Clinical Protocol Template in the anthropics/healthcare clinical-trial-protocol skill opens by asking for the procedures used to select each participant's dose of the study intervention and the control product. For drugs, that covers four things: the timing of dosing (e.g., time of day, interval), the duration of administration, the planned route of administration (e.g., oral, nasal, intramuscular), and the relation of dosing to meals.